While tidying her configuration after an upgrade, Ingrid finds an old line in `~/.claude/settings.json` that she copied from a colleague long ago: `skipAutoPermissionPrompt`. She toggles it, sees no change in how Claude Code behaves, and wonders whether she put it in the wrong file.

The file is fine. `skipAutoPermissionPrompt` is a Claude Code permission setting whose scope is user or managed settings, and `~/.claude/settings.json` is the user file. The explanation is the version: the key does nothing in Claude Code v2.1.353 and later. On such a version, Ingrid can delete the line without changing anything.

An administrator who finds the key in managed settings, the settings an organization deploys, faces the same situation on machines running v2.1.353 or newer. It is a separate key from `skipDangerousModePermissionPrompt`, which skips the confirmation dialog before bypassPermissions mode.